**`properties:`, `required:` and `additionalProperties:` as symbol keys in a Ruby schema**

`properties:`, `required:` and `additionalProperties:` are JSON Schema keywords written as symbol keys inside a raw schema hash for the Claude Ruby SDK. Their values are ordinary Ruby data: each type name is a string, the required field names form an array of strings, and `additionalProperties` is the boolean `false`, which structured outputs needs on every object. This hash goes under `schema:` in `output_config`'s `format`:

```ruby
{
  type: "object",
  properties: { name: { type: "string" }, demo_requested: { type: "boolean" } },
  required: ["name", "demo_requested"],
  additionalProperties: false
}
```